In `tres-recon-gaps`, a skill of the TRES Finance plugin for Claude Code, the target date is settled before any data is fetched, because the reconciliation queries are scoped to a specific date through the `endDate` parameter. If the user explicitly stated a date, Claude uses it. Otherwise Claude assumes today's date and informs the user:

> "I'll fetch reconciliation gaps for today (YYYY-MM-DD). Let me know if you want a different date."

Dates are written in ISO format, `YYYY-MM-DD`, throughout.